A developer in Bengaluru keeps a spreadsheet of the plugins she adds to Claude, with a column for the exact tool names each one brings. She has just added a bill checker for her electricity and gas accounts and needs to fill in its row.

The plugin is MyBills AI, which checks household bills in India inside the chat. Its Claude marketplace listing, titled "MyBiils AI", names four tools:

- `choose_option`
- `clear_chat`
- `open_agent`
- `send_message`

All four names are lowercase, with an underscore joining two words. Her spreadsheet row for MyBills AI therefore holds four entries: `choose_option`, `clear_chat`, `open_agent` and `send_message`.